**Lending Claude a personal token**

Elena, a DevOps engineer, sees Claude get refused on a GitHub Actions operation in her Slack channel. Her own account can perform it, so she plans to add `api.github.com` as a custom connector with her token and let Claude borrow her access.

The workaround has no effect on what Claude can do. In a Claude Tag channel, Claude acts on GitHub as the Claude GitHub App, its own GitHub identity, and that identity carries a fixed set of GitHub Actions permissions. Claude's GitHub requests always act as the app, so a custom connector holding Elena's token doesn't change those permissions.

Within the fixed set, the repository's grant level matters: with **Read-only**, Claude reads workflow runs but can't change them, while **Read and write** adds actions such as re-running or canceling a run. Sending `repository_dispatch` events and approving held runs stay unavailable either way.